**Porting Go code to the tool runner: which type names change?**

Code that matched response blocks as `TextBlock` needs different names once it moves to the tool runner in the Anthropic Go SDK. The runner is a beta feature created through `client.Beta.Messages`, and it works with Beta-namespace types from prompt to reply.

```go
Messages: []anthropic.BetaMessageParam{
    anthropic.NewBetaUserMessage(anthropic.NewBetaTextBlock("When does the next train leave?")),
},
```

```go
case anthropic.BetaTextBlock: // not TextBlock
    fmt.Println(block.Text)
```

The prompt is a slice of `anthropic.BetaMessageParam`, and text in the reply is recognized by the case `anthropic.BetaTextBlock`.